A backend engineer at an events company is drawing up the parts list for a feature that lets attendees join Zoom meetings from the event page. She wonders whether calls to Zoom's REST API belong in the design from the start, or only for certain jobs.

The Zoom plugin for Claude, a partner-built plugin in anthropics/knowledge-work-plugins, answers this in its `/build-zoom-meeting-app` skill. Step four of the workflow reads: "Add REST API only for meeting creation, resource management, or reporting." By that point in the workflow, a project that needs actual Zoom meetings has already been routed to the Meeting SDK.

The engineer can check her feature against those three purposes. If her system has to create the meetings, manage Zoom resources or produce reports, Claude is told to add the REST API for that work. If the feature needs none of the three, the REST API stays out.